# Join and Start Failures in the Zoom Meeting SDK for React Native

The Zoom plugin, kept under `partner-built/zoom-plugin` in Anthropic's knowledge-work-plugins repository on GitHub, is a Claude plugin for planning, building and debugging Zoom integrations. Among its files is a troubleshooting guide titled "Common Issues" for developers who use the Zoom Meeting SDK in React Native apps. The guide has five topics: `joinMeeting` failures, `startMeeting` failures, misuse of the provider and hook, iOS initialization issues, and an Android crash risk tied to language settings.

The first two topics concern the calls that bring a user into a meeting, and the guide gives each call its own checks.

When `joinMeeting` fails immediately, three things need examining. The meeting number must be in a valid format, and the password must be validated along with it. SDK initialization must have succeeded before the call was made. The validity window of the JWT (JSON Web Token), meaning the period in which the token is valid, also needs checking.

A failing `startMeeting` call leads to a different credential, `zoomAccessToken`, which the guide also calls the ZAK. The developer should verify that this token is present and has not expired. A live token is only half of the check: the host account and the ownership of the meeting must also match the ZAK context.

The two lists therefore each include a time-limited token but differ in the rest. The join checks look at the meeting details and at initialization, while the start checks look at the host account and at who owns the meeting.